**Every so often the JSON from Claude just stops partway and my parser throws. I thought a schema prevented that?**

A schema sets the shape of the answer, but the response can still end early. Two things can cut off Claude structured outputs (JSON outputs set through `output_config.format`): a refusal, and reaching the token limit.

Each response carries a stop reason, which says why generation ended. Read it before you hand the text to a parser, and route refusals and token-limit endings to their own handling. If you stream, the stop reason is in the `message_delta` event, so check it there before using the output.

On models later than Claude 5.5, a stop reason can also tell you about the rare response that doesn't match your schema.